**The Claude Desktop config I pulled from the Admin API shows some bracketed text where my header values should be. Will writing it back erase them?**

It won't. Saved header values are never returned, so in every `headers` or `customHeaders` map each stored value reads as `[stored on server - enter a new value to replace]`. Sending that placeholder back keeps the stored value. Two situations require the actual value, and the write fails with `400` without it. One is when nothing is stored under that header name yet, as on a first write or after renaming a header or server. The other is when the same write changes where those headers are sent, for example by setting a new `baseUrl`.